**Q: My site lets people upload photos. Where would those go if Claude is hosting it on Ample Computer, and could I send someone a link to one?**

They can go in a storage bucket, which is a container for files. Using Ample Computer, a website and app hosting plugin in the Claude marketplace, Claude can create buckets for images, uploads and other files. Sharing is covered too: the plugin's listing says Claude can share files with a public link.

The plugin lists seven tools for buckets:

- `ample_bucket_create`
- `ample_bucket_credentials`
- `ample_bucket_delete`
- `ample_bucket_get`
- `ample_bucket_list`
- `ample_bucket_publish`
- `ample_bucket_put`